Whether a Zoom App should call a given Zoom Apps SDK API depends on the context it is currently running in and on its capability set, and calls should be limited to APIs that are supported there. A developer finds this out by looking at what initialization and capability negotiation returned. That advice forms the fourth step, "Confirm SDK Capability Usage", of the Zoom Apps SDK preflight runbook in the partner-built Zoom plugin for Claude.